Access Transparency events are delayed, not lost, when Anthropic's Compliance API is off. For an organization enrolled in Access Transparency, recording of these events continues, although the organization can't read them during that time. Once the Compliance API is back on, the Activity Feed (`GET /v1/compliance/activities`) returns them. Ordinary Activity Feed events work differently: new activity isn't recorded while the Compliance API is off, and it can't be recovered afterward.